`AnthropicReadOnlyAccess` consists of three grants on Claude Platform on AWS: `Get*`, `List*` and `CallWithBearerToken`, the action for authenticating with an API key. The name of this AWS managed IAM policy does not mean metadata only. Its two wildcards reach stored content across every workspace, including the bytes of files, the contents of skills, batch results, session conversation history and whatever memory stores hold.